An agent that researches suppliers for a furniture importer has two problems. Finance wants a firm ceiling on what one run can cost, and the agent sometimes gets cut short with its report half written.

Claude Platform has a separate feature for each. A session budget is a hard spending limit in US dollars on one session, measured at public list prices. In Managed Agents the amount is given in cents, so "500" sets a limit of $5. That answers the finance request.

A task budget addresses the unfinished reports. It tells Claude how many tokens it has for a full agentic loop, so Claude can plan its work and finish before the budget runs out. The session budget is counted in money and caps spending, while the task budget is counted in tokens and informs Claude's planning.